The metric `pull_requests_by_claude_code` in the Claude Code Analytics API is the number of pull requests created through Claude Code's PR functionality. Its sibling, `commits_by_claude_code`, is the number of git commits created through Claude Code's commit functionality. Both are defined by how the commit or pull request was made, namely through Claude Code's own features. They appear in each daily record inside the `core_metrics` object:

```json
"commits_by_claude_code": 12,
"pull_requests_by_claude_code": 2
```